The customer / external update template belongs to the stakeholder-update skill in Anthropic's product-management plugin, found in the GitHub repository anthropics/knowledge-work-plugins. The skill holds that customers want to know what is new, what is coming, how it benefits them and how to get started. Its template has four parts:

```
What's new:
- [Feature] — [Benefit in customer terms]. [How to use it / link].

Coming soon:
- [Feature] — [Expected timing]. [Why it matters to you].

Known issues:
- [Issue] — [Status]. [Workaround if available].

Feedback:
- [How to share feedback or request features]
```